Users of a live-chat shopping assistant complain that replies take too long. The Claude API bill is within budget, but the developer reaches for `/claude-api cost-optimize` anyway, hoping that a leaner setup will also be a faster one.

That workflow targets a different constraint. `cost-optimize` reduces spend per completed task, and several of its levers add latency: batch processing above all, and re-running failures at higher effort. Applied to a slow chat product, those levers work against the goal.

The workflow to choose is its sibling, `latency-optimize`, which is meant for cases where response time rather than spend is the constraint. For the shopping assistant, waiting time is the complaint, so the developer starts there. If cost later matters as well, seconds should be reported beside dollars so that each change is judged on both.